**Q: I've got a big job that needs lots of subagents coordinated in Claude Code, and I'd like to rerun it later. Do I have to hand-write an orchestration script?**

No. Claude Code's dynamic workflows cover this. A workflow is a script that orchestrates many subagents, stored as `workflows/*.js`. Claude writes the script, and you save it from `/workflows`. Each saved workflow then runs as a `/<name>` command. Saved workflows load at startup when workflows are on.

You can keep them at project scope in `.claude/workflows/`, committed for the team, or at global scope in `~/.claude/workflows/` for all projects on your machine. When both have a workflow with the same name, the project's version takes precedence.